Alter Domus chose Claude on Amazon Bedrock using two criteria, according to Anthropic's case study: how accurately the model read the dense, varied financial documents the business handles, and whether it could run on infrastructure the company already trusted. The fund administrator already ran on AWS, so building its AI platform there kept every document and query inside the environment that its security and compliance controls already covered. Governance and data protection were designed in from the start.